A support team manager at a furniture retailer reads her channel's Claude configuration and finds several blank values, yet she wants to know what is really in effect there. Her engineer explains that there are two views.

The Get Slack Channel endpoint for Claude Tag (beta) returns one channel and its settings. By default, `settings` holds what the channel itself stores, and a null value means the setting is not set on the channel and is inherited. Adding `include_inherited=true` switches to the effective view:

```
GET /v1/organizations/claude_tag/slack_channels/{id}?include_inherited=true
```

Now `settings` holds what applies in the channel once the settings levels above it are taken into account. One caution for the engineer's code: in this mode the request fails with 503 when a settings level could not be read, instead of resolving against that level.